test-writer, a subagent template in the claude-automation-recommender skill of Anthropic's claude-code-setup plugin, is meant for generating comprehensive test coverage, and it writes tests that match a project's conventions. A subagent is a specialized Claude instance with its own context window and tool access. The skill recommends test-writer when coverage is low (few test files relative to source files), when a test suite exists (`tests/` or `__tests__/` is present), or when a framework such as jest, pytest or vitest is in the dependencies. It uses sonnet with Read, Write, Grep and Glob.